**Q: I want our computers' managed settings for Claude Code to point at our Enterprise Admin Console organization. I see two IDs in the settings, though, and the key is already filled in with another organization's ID. Which do I use, and do I overwrite the old one?**

A: After you turn on sign-in from Claude Code, go to **Organization settings > Organization and access** and copy the **Organization ID**, not the **Parent organization ID**. Add it to the managed settings, and deploy them to your pilot developers' computers first:

```json
{
  "forceLoginOrgUUID": "xxxxxxxx-xxxx-xxxx-xxxx-xxxxxxxxxxxx"
}
```

Since `forceLoginOrgUUID` already holds another organization's ID, list both: `"forceLoginOrgUUID": ["other-id", "your-id"]`.

Beforehand, have developers remove `ANTHROPIC_API_KEY`, `ANTHROPIC_AUTH_TOKEN`, and `apiKeyHelper`, because Claude Code doesn't start a session that has them on such a computer.